**Estimating Claude API cost from code: what do I check in the system prompt?**

Two things, and they apply to the whole prefix, meaning the system prompt together with the tool schemas. First, measure size: how large is the system prompt, and how large are the schemas? Second, look for dynamic content: is any value that changes between requests, such as a timestamp or a request ID, interpolated into either one?

Trace the code that assembles these strings, since the interpolation may happen after the template is loaded. A usage report gives token totals, but it can't tell you that a request ID is being written into the prefix. Record both findings in the cost profile.